Leila's museum audio-guide scripts come from the Claude Messages API, streamed through the Python SDK. Her recovery code cuts the last word of an interrupted reply and later rejoins with `" "`. When the cut falls at a new paragraph, two paragraphs merge, and when almost nothing arrived, the code crashes while unpacking.

Both problems go away if the code remembers the separator and checks the word count. Inside the `except` block, with `partial` holding the text received so far:

```python
parts = partial.rsplit(maxsplit=1)
if len(parts) < 2:
    raise
saved, last = parts
gap = partial.rstrip()[len(saved) : -len(last)]
```

`saved` is the text without its last word, and `gap` is the space or line break that came before that word. With one word or less there is nothing to resume, so the error is re-raised. Trimming suits languages that put spaces between words, and resuming works for text only, on Claude 4.6 and later models.